No translation appears on a lesson page unless the teacher has named the language to translate into, and the documents use the phrase "home language" instead of picking a particular language. These two limits come from the reading level and workload rules in `references/output.md`, the output contract of the `k12-lesson-plan-creation` skill that is included with Claude for Teachers.